A fitness coach's app streams workout programs from `claude-opus-4-8` to a phone screen. Its parser was written for ordinary streams, and the developer hopes to reuse it untouched after enabling continuation of unfinished turns. In testing, week three prints twice.

Continuation here means Resumable Messages, in beta on Claude Platform under the header `resumption-2026-10-08`. It has its own response fields, stop reasons, and stream events, so the parser needs updating:

- A delta can carry `replayed: true`. Skip it on screen if that output was already shown, but still build the block from every delta.
- The resumption token comes only at the end of a response.
- After a stream `error` event on a resuming request, remove the failed stream's new output from the display and resend with the same token.

`end_turn` and `tool_use` stops have their own handling steps under the feature.